An on-call engineer named Devon finds two values in the log of an agent run that mangled some configuration files: a session ID and a UUID labeled as the restore point. What does he type to undo the damage?

The run used the Claude Agent SDK's file checkpointing, where each prompt that starts a turn is a checkpoint and its user message's UUID identifies it. With Claude Code installed, so that the `claude` executable is available, one command restores the files:

```bash
CLAUDE_CODE_ENABLE_SDK_FILE_CHECKPOINTING=true claude -p --resume <session-id> --rewind-files <checkpoint-uuid>
```

The session ID goes after `--resume` and the checkpoint UUID after `--rewind-files`. Files the agent created are deleted, and files it modified return to their content at that point. The rewind doesn't undo what a Bash command such as `sed -i` did to a file, unless a tool such as Write or Edit had modified that file in the main conversation.